**A retry that lands on a different model**

Suppose client code retries a Claude Fable 5.2 request on Claude Fable 5.1. The older model can't read the conversation's Claude Fable 5.2 thinking blocks, so the API drops them and the next turn may be slower and more expensive. Routers and classifier refusal fallbacks that change models produce the same effect. Since the call succeeds, no error reveals the loss. To see it, add the beta header:

```text
anthropic-beta: thinking-binding-controls-2026-08-01
```

Each dropped block is then listed in `input_transformations`, labeled `reason: "model_binding_mismatch"`.